**My gateway rewrites upstream errors into our own format. Is there anything to preserve for Claude Code's auto mode classifier requests?**

Yes, one status and one code. Claude Code marks some of its own classifier requests with `"fallback_check":1` in `metadata.user_id` when auto mode's server-side checks don't reach a session. Where the API has stopped accepting these requests from an organization, it answers with a `400` whose `error.details.error_code` is `auto_mode_gateway_check_retired`.

When your LLM gateway rewrites that error, leave the status as `400` and retain the string `auto_mode_gateway_check_retired`. It can stay in `error.details.error_code`, or you can put it in the error message.